**Having Claude summarize each transcript the same way**

A person who regularly uploads meeting transcripts and wants each turned into a structured summary can state the routine once instead of retyping the request. The sentence "When I upload a meeting transcript, create a structured summary using this template" works as a standing rule if it is saved in the project instructions of a Claude project. Because those instructions reach all conversations in the project, the workflow is in place in any chat started there.